**Is upgrading the session-creating service enough?**

*I bumped the Claude SDK in the app that creates our Managed Agents sessions, and the async tools field is there now. Tool calls are served by a separate process running `EnvironmentWorker` on an older release. Can that one wait?*

It shouldn't wait. When `EnvironmentWorker` or the session tool runner serves your tool calls, update it before you use async tools, the mode in which the agent keeps working while calls run. Upgrade that process first, then begin creating sessions with `async_tools={"type": "enabled"}`.

Check the rest of your tooling too. Older versions of the SDKs and of the `ant` CLI don't have the `async_tools` field at all, so any place that needs to set it should be on the latest version.